**Q: Am I right that message threads helps more when the conversation is huge than when it's short?**

Yes. According to Anthropic, the more context an agent carries, the more message threads can reduce time to first token, which is the wait before Claude starts responding. Message threads is the Messages API feature that lets an agent send only what is new since the last turn instead of its whole history. Anthropic points to conversations of hundreds of thousands of tokens as the stage where resending everything adds time, and the result it reported on November 2, 2026 was for requests with 500k to 1M tokens.